An eval needs one model answer per test item before anything can be graded. In the Anthropic Python SDK, each answer comes from calling `client.messages.create` with a model, a `max_tokens` limit and the messages, then reading `response.content[0].text`. The "Building evals" recipe in the Claude Cookbook (March 3, 2024) wraps those two steps in a function and loops over its leg-counting items, passing each animal statement through the `build_input_prompt` template first. That wrapper is named `get_completion`.

```python
# client = Anthropic(); MODEL_NAME = "claude-opus-4-8"
def get_completion(messages):
    response = client.messages.create(model=MODEL_NAME, max_tokens=5, messages=messages)
    return response.content[0].text

outputs = [get_completion(build_input_prompt(question["animal_statement"])) for question in eval]
```